**Creating a workspace is a routine call, so why would it need a token once I include `external_key_id`?**

That field changes how the workspace's data is protected, which makes the request a sensitive action in a Claude Console organization. Sensitive Admin API actions need an access token with the `org:admin` scope by default. For external keys, these requests qualify:

```
POST /v1/organizations/external_keys
POST /v1/organizations/external_keys/{external_key_id}
POST /v1/organizations/workspaces                  (with external_key_id)
POST /v1/organizations/workspaces/{workspace_id}   (with external_key_id)
```

The first two create or change the external key itself. The last two set a workspace's external key, either when the workspace is created or on one that already exists. With default settings, an API key is refused for all four.